**Q: I inherited a messy IP register and I'm worried some dates slipped. What deadline problems will the ip-legal portfolio audit look for?**

The deadline hygiene check in `/ip-legal:portfolio --audit`, from Anthropic's claude-for-legal repository, looks for three problems. First, it finds deadlines in `grace` status, which cost a surcharge, although acting now avoids lapse. Second, it finds `lapsed` assets that aren't marked `abandoned` or `cancelled`; each should be revived or have its status updated. Third, it finds assets with no `next_deadlines` computed, which means either data is missing or the skill doesn't know the jurisdiction. The audit reports a count for each. The skill's dates are computed for reference only, so verify them against the registry before filing or paying.